Suppose a long report is about to be sent to a Claude model and its size in tokens has to be known first. The accurate figure comes from asking the Claude API to count it. One detail decides whether the answer applies: token counts are specific to each model, so the model ID in the counting request must match the one planned for inference. The endpoint that does this work is `count_tokens`, called as `POST /v1/messages/count_tokens`.